Once an agent (`agent_abc123`) and an environment (`env_abc123`) exist in Claude Managed Agents, one request brings them together in a session. Its body looks like this:

```json
{
  "agent": { "type": "agent", "id": "agent_abc123", "version": 1 },
  "environment_id": "env_abc123",
  "async_tools": { "type": "enabled" }
}
```

What comes back includes a session ID such as `sesn_abc123` in the `id` field. Over raw HTTP with the `managed-agents-2026-04-01` beta header, the endpoint that takes this body is `POST https://api.anthropic.com/v1/sessions`.